**Audit exercise: can each reported number be traced?**

A final summary from an eval hill-climb (`/claude-api hillclimb`, the loop that improves a Claude-powered app against a fixed eval) makes four claims. Each round's files live in a `vN/` directory. For each claim, decide whether the record supports it.

**Claim 1: a score on held-out cases that the author wrote privately. It was printed to the terminal log.**
Not supported. A number that will be reported must land in the recorded `vN/` layout and never only in a run log. Privately authored held-out cases and their raw results fall under the same rule.

**Claim 2: round 2's test score, from a remote session that has since ended.**
Supported only if `v2/` was copied out. On an ephemeral session or machine, such as a remote session or a CI runner, each round's `vN/` should also be copied to storage that survives it.

**Claim 3: `$/run` for round 3, on a machine without the full report viewer.**
Supported if `cost_usd` was computed from each result row's `model` × `usage`. The `$/run` and `spend` columns both rest on `cost_usd`. The full viewer derives it when it is on disk, and otherwise the computation falls to whoever runs the loop.

**Claim 4: total spend against the budget, read from a variable that the runner incremented after each successful case.**
Not supported, for two reasons. Spend is never tracked as a maintained counter, and this counter skipped failures. The correct total is `sum(cost_usd)` across every `vN/results.jsonl`, plus the billed `usage` of failed attempts recorded in each variant's `errors.jsonl` sidecar. An attempt that failed but was billed still counts.